An application talking to an agent on Anthropic's managed harness sends user messages in one direction and receives a stream of results in the other, delivered over server-sent events (SSE) while Claude runs tools on its own. User turns, tool results and status updates all belong to this exchange. In Claude Managed Agents, which is in beta, these messages between application and agent are named events.